A team lead at a web hosting company wants developers kept out of two permission modes in Claude Desktop's Code tab, including when they work on remote servers whose configuration he doesn't control. A note in the team wiki hasn't been enough.

On a Team or Enterprise plan, an administrator sets the keys in managed settings, which keeps users from overriding them:

```json
{
  "permissions": { "disableBypassPermissionsMode": "disable" },
  "disableAutoMode": "disable"
}
```

`permissions.disableBypassPermissionsMode` prevents users from enabling Bypass permissions mode. `disableAutoMode` makes Auto mode unavailable in the mode selector, and it is also accepted under `permissions`.

Remote work is covered as well. An SSH session runs Claude Code on a remote machine through Desktop. If either key is set in the managed settings in force on the local machine, the SSH session's mode selector doesn't offer that mode, whatever the remote host sets.